**Which part of the Kemory Plugin runs locally**

One item included in the Kemory Plugin runs on the user's own computer, according to the plugin's Claude marketplace listing. The plugin as a whole supplies memory that persists across sessions and also bundles skills, commands and hooks. The item described as running on the user's machine shares its name with the memory system itself: it is called Kemory.